**Budget checks in sessions with async tools**

A session budget is checked at an extra point when a Claude Managed Agents session (beta) has async tools: before each tool call, in addition to before each model request. After the session reaches the cap, new tool calls do not run. Work that is already open is a different matter. It can go on adding to list cost, the total at public list rates, until it ends, and this includes a call that you allow at the cap.